For a team on Google Cloud that wants adaptive thinking (Claude setting its own reasoning depth per request) through either Managed Agents or the Messages API, seventeen models qualify: Claude Fable 5.2, 5.1, and 5; Claude Mythos 5.2, 5.1, and 5; Claude Opus 5.6, 5.5, 5, 4.8, 4.7, and 4.6; Claude Sonnet 5.6, 5.5, 5, and 4.6; and Claude Haiku 5.5. The offering that covers both APIs is Claude Models on Google Cloud (Anthropic managed).